**I've been assuming Desktop Commander is basically a file browser for Claude. It reads my folders and that's about it, right?**

No, file access is only half of it. According to its Claude marketplace listing, Desktop Commander combines local filesystem access with full terminal control, and it uses the two together to handle technical tasks that you request in natural language. The listing describes the range of work as running "from organizing repositories to creating complete applications." So tidying a repository is one end of what Desktop Commander is offered for, and producing a whole application is the other. The terminal side shows up in its tool list too, which includes `start_process` and `interact_with_process` alongside file tools such as `read_file` and `write_file`.